The drift-analysis template of the portfolio-rebalance-review skill, in Anthropic's Claude for Financial Advisors plugin, handles illiquid sleeves in a note placed directly under the drift table. A sleeve is a portion of the household's allocation. When an illiquid one is outside its band, the template describes the breach as "a pacing signal, not a trade instruction". Its stated reason is that such a sleeve cannot be traded back.